Three times now, a developer of a chess-opening trainer has rechecked his server address, because creating an agent prints an error code before anything else. He is running self-hosted Claude Managed Agents and using the `ant` CLI with an agent defined in a Markdown file:

```bash
ant apply --yes quickstart-agent.md
```

The first output is a warning that the command `could not determine the organization and workspace`, together with a `404` error. On a self-hosted server, that warning is expected and does not signal a failure. The command carries on and creates the agent.

To see the result for himself, he can look up the agent's ID by the name set in the file, here `Quickstart agent`:

```bash
ant beta:agents list --format raw \
  --transform 'data.#(name=="Quickstart agent").id' --raw-output
```

Both commands need `ANTHROPIC_BASE_URL` and `ANTHROPIC_API_KEY` set for his own server. Without them, `ant` calls the hosted service.